The `meeting-sdk/linux` skill belongs to the partner-built Zoom plugin for Claude, kept in the anthropics/knowledge-work-plugins GitHub repository at `partner-built/zoom-plugin/skills/meeting-sdk/linux/SKILL.md`. It gives guidance for building headless meeting bots, meaning bots that run without a graphical interface, with the Zoom Meeting SDK on Linux. Its subject matter covers server-side meeting participation, raw media capture, transcription and AI-powered meeting automation.